**Q: I tune the thinking budget per turn on the Claude Messages API. It's just a request setting, so it can't touch the prompt cache, can it?**

It can, and for messages it always does. The thinking configuration, which means the mode plus `budget_tokens` in extended mode, gets rendered into the prompt. Changing it therefore invalidates cached message blocks every time.

The effect on the earlier cache levels is model-specific. On models that render the thinking configuration ahead of the tools and system content, those two caches are invalidated as well. If you want a conversation's cached history to keep producing hits, use the same thinking mode throughout, and in extended mode the same `budget_tokens` value.